**Questions and answers on the synthesize-research skill**

*When is it the right tool?* Synthesize-research, part of the product-management plugin in Anthropic's anthropics/knowledge-work-plugins repository, is intended for a user facing a pile of interview notes, survey responses or support tickets. It also fits when themes must be extracted and findings ranked by frequency and impact, or when raw feedback should become roadmap recommendations.

*What method does it use for qualitative material?* It calls thematic analysis the core method for synthesizing qualitative research. The six steps are familiarization, initial coding, theme development, theme review, theme refinement and report.

*Does coding begin immediately?* It does not. Coding, the tagging of data with descriptive labels, waits until familiarization is done, and familiarization means reading through all the data first.

*How is a weak theme caught?* Theme review tests the themes against the data. It asks whether each has sufficient evidence, whether the themes are distinct from one another, and whether they tell a coherent story.

*What happens between review and write-up?* Theme refinement gives each theme a clear name and definition, with a description of 1-2 sentences. The report step then presents the themes as findings backed by supporting evidence.

*Are personas always produced?* They appear only if the research reveals distinct user segments. In that case each segment or persona is set out with a name and description, key characteristics and behaviors, and unique needs and pain points. An estimate of its size is included if data is available.